**plugins/example-plugin/skills/example-command/SKILL.md**

The file `plugins/example-plugin/skills/example-command/SKILL.md` belongs to the example-plugin in Anthropic's GitHub repository `anthropics/claude-plugins-official`. It is a sample user-invoked skill, meaning a skill that a Claude Code user runs by typing a slash command. The file demonstrates the frontmatter options available to such a skill and the `skills/<name>/SKILL.md` directory layout. Its own frontmatter opens with these lines:

```yaml
name: example-command
description: An example user-invoked skill that demonstrates frontmatter options and the skills/<name>/SKILL.md layout
```